A penetration tester finds that a company's configuration service for the Claude for Office add-in decodes the incoming token, reads `preferred_username`, and returns that person's settings without verifying anything. The service is a bootstrap endpoint, which receives the user's Entra token as a Bearer header when `entra_sso=1` is set in the manifest.

The claude-for-msft-365-install plugin's bootstrap command calls JWT validation the security boundary and describes such a handler as "an open endpoint with extra steps." The repair has three parts. Verify the signature against Microsoft's JWKS at `https://login.microsoftonline.com/<TENANT_ID>/discovery/v2.0/keys`, using a library such as `jose` or `PyJWT` with `cryptography`. Check `aud` and `iss` exactly. Then pull `oid`, the user's stable object ID, for the lookup, since email claims such as `preferred_username` can change and `oid` doesn't.